A podcast platform generates show notes through the Claude API. Its engineer moves the job from Claude Opus 5.5 to Claude Opus 5.6, confirms that every request field is valid, and still gets a 400 error. Nothing in the payload explains it.

One cause lies outside the request body: the organization's data retention arrangement. Claude Opus 5.6 (`claude-opus-5-6`) is a Covered Model, and Claude Opus 5.5 isn't. It requires 30-day data retention unless the organization is eligible to use it with zero data retention (ZDR). On the Claude API, a request that doesn't meet the requirement returns a 400 error.

The engineer should find out which arrangement the organization has. Standard data retention needs no change, and Enterprise Frontier Safeguards ZDR permits the model. Any other ZDR arrangement is Legacy ZDR, under which not every organization can use Claude Opus 5.6.